**Type checking a big Python project from Claude Code**

When a Python codebase is large, the efficiency of a type checker matters. The Claude marketplace carries a Claude Code plugin whose entry speaks to this case, claiming that the underlying checker was designed for performance and handles the analysis of large Python codebases efficiently. The checker is Microsoft's Pyright, and the entry making the claim is the one for the Pyright LSP plugin.